**Unimplemented methods and forward-declared types in Zoom SDK code**

Leaving out a pure virtual method, one that a Zoom Windows SDK header marks with `= 0`, produces the error pattern "cannot instantiate abstract class". Using a type for which only a forward declaration is available produces the pattern "incomplete type", and the remedy is to include the header that carries the full definition. The Zoom plugin's Windows Meeting SDK build-errors guide, in Anthropic's knowledge-work-plugins repository, lists these among its common patterns for build errors.